`roles/claude.viewer`, displayed as Claude Viewer, is one of three predefined IAM roles in Claude Models on Google Cloud (Anthropic managed), the Anthropic-run Claude API reached through a Google Cloud project. It grants every `get` and `list` permission on workspace resources. The role is read-only, so its holder can retrieve and list those resources but cannot create or change them.